A capacity of 600 with 100 refilled per second is the allowance for the shared pool of traffic from Anthropic's IP ranges. Every other IP address gets its own smaller bucket, with a capacity of 30 and a refill of 2 per second.

```ts
const TIERS = {
  anthropic: { capacity: 600, refillPerSec: 100 }, // shared pool
  other:     { capacity: 30,  refillPerSec: 2   }, // per-IP
};
```

Together with an `ANTHROPIC_CIDRS` list of those ranges, these values define the tiered token-bucket limiter for authless MCP servers shown in `abuse-protection.md`, a TypeScript example from the `build-mcp-app` skill of Anthropic's `mcp-server-dev` plugin.